An organization running Claude Code sessions on its own infrastructure can keep a set number of runners going and have sessions spread among them. A runner is a long-lived process that takes sessions and launches a Claude Code process per session. Anthropic's self-hosted environments offer two runner modes, fixed and on-demand, and this arrangement is the fixed one.